**Decision guide: three `/claude-api` subcommands in Claude Code**

The `claude-api` skill ships with Claude Code and supplies Claude with reference material for the Messages API and for Claude Managed Agents (beta), Anthropic's hosted surface for server-managed stateful agents. Three of its subcommands suit three different situations.

**Your code modifies conversation history and you use thinking.** Choose `/claude-api preserved-thinking-migration`, run from the repository where requests are assembled. It finds and fixes the edits that invalidate preserved `thinking` blocks, which stay valid only while the `system` prompt, `tools`, and messages ahead of them are unchanged.

**You have no Managed Agent yet.** Choose `/claude-api managed-agents-onboard`. It interviews you, explaining the difference between Agent configs and Sessions along the way. It templates an agent config, configures environments and tools, sets up the session loop, and produces runnable code in your language.

**You have an agent and want its settings reviewed.** Choose `/claude-api managed-agents-secure`, available in the skill bundled with Claude Code. It compares the agent's settings with the guide "Secure your Managed Agents deployment". Put the agent's ID after the subcommand; if you leave it off, the skill asks.

The three also differ in their effect on your project:

| Subcommand | Result |
| --- | --- |
| `preserved-thinking-migration` | Replaces history edits in your code |
| `managed-agents-onboard` | Emits new runnable code |
| `managed-agents-secure` | Changes nothing and delivers a report |

That security report contains each setting to change with a recommended value, the questions that only you can answer, and a statement of what the skill did not read.